**Tool state across a Resumable Messages pause**

Resumable Messages (Claude API, beta) has two rules for carrying tool state from a paused response into the request that continues it. First, a complete `tool_use` block, which is Claude's call to a client tool, is returned in the `assistant` message with no `tool_result` answering it. Second, if a response in the turn returned a `container`, the resuming request includes the container ID as well as the token in `resumption.token`.